During code review, Lars notices that a colleague's mobile app calls a single method when the customer closes a support chat and does nothing more. The colleague believes that ending the chat shuts everything down.

The Contact Center runbook in the Zoom plugin (Anthropic's knowledge-work-plugins repository) says otherwise. In the Zoom Contact Center SDK, an end action is not the same as releasing the service. The end actions it names are `endChat`, `endVideo` and `endScheduledCallback`. Besides calling one of these, the integration must apply the platform-specific cleanup: `logout` or `logoff`, and the release or uninitialize APIs.

Lars asks for that cleanup to be added for each platform the app ships on. He also points to one of the runbook's probes: chat, video and scheduled callback should each be startable and endable once without stale state.